**Who rejects a request with a bad secret**

Refusing unauthorized requests is the MCP server's job, because Claude only passes the secret along and performs no validation. The server has to test each request and turn away any that fails. Comparing a value from a request header with a copy that you stored is the check for an API key. Confirming that your identity provider, the service managing users' accounts, issued the secret for this specific server is the check for an OAuth access token. The MCP Python SDK's authorization guide shows where the OAuth check goes.